An agent answering shoppers about their orders should not claim a change unless a tool actually made it. It should also state order facts only after reading an order, which the `calls_one_of` check covers, and answer policy questions only after reading a policy. In the commerce-builder Claude Code plugin (anthropics/commerce-agents), the `/add-commerce-flow` command names these three behaviors as the first eval cases to write for the `customer-care` shopping flow.